**An `HSM` key encrypts the EFS bucket, if policy permits**

Encryption of a Google Cloud bucket for Enterprise Frontier Safeguards (EFS, beta) customer-owned storage relies on a Cloud KMS key at the `HSM` level, which the setup's Terraform file creates for you. Put two questions to whoever manages your organization's policies before applying it. Is the bucket's project allowed? That answer is in `constraints/gcp.restrictCmekCryptoKeyProjects`. Is `HSM` among the permitted levels? That one is in `constraints/cloudkms.allowedProtectionLevels`.